**Q: My prompt asks for JSON, so I figure LlamaIndex's `MultiModalLLMCompletionProgram` hands me a JSON string and I parse it myself. Correct?**

No parsing step was needed in the Claude Cookbook's LlamaIndex multi-modal notebook (Python, March 8, 2024). The prompt there did ask for JSON matching a Pydantic schema, but the value returned by `response = llm_program()` was a parsed Pydantic object. The program was built with `output_cls=TickerList` and an `AnthropicMultiModal` LLM, where `TickerList` has a `fund` string and a list of `TickerInfo` models. Running `print(response)` displayed:

```
fund='ARKK' tickers=[TickerInfo(direction='Buy', ticker='TSLA', company='TESLA INC', shares_traded=93664, percent_of_total_etf=0.2453)]
```

The entry inside `tickers` is a `TickerInfo` instance, so the nested level was parsed as well.